**Q: Which Anthropic headers go on a create-memory call to Amazon Bedrock?**

The Claude API's beta Create a Memory endpoint on Amazon Bedrock (`POST /anthropic/v1/memory_stores/{memory_store_id}/memories`) accepts two Anthropic headers, and both are listed as optional:

- `anthropic-version`, a string.
- `anthropic-beta`, an array of `AnthropicBeta` values.

Anthropic's example request for creating a memory, which is a text document at a path in a memory store, sends both of them:

```bash
-H 'anthropic-version: 2026-10-21' \
-H 'anthropic-beta: managed-agents-2026-04-01'
```

The two dates differ, so take care not to swap them: `2026-10-21` is the version value, while `managed-agents-2026-04-01` is the beta value. The same example also sets `Content-Type: application/json` for the JSON body.